**Closed my Claude Code tab in VS Code by accident. Quick way to get it back?**

Press Cmd/Ctrl+Shift+T, using Cmd or Ctrl as fits your keyboard. Claude Code 2.1.139, released May 11, 2026, gave the VS Code extension this shortcut to reopen the most recently closed session tab. It brings back the last session tab you closed, which is the one you just lost. The shortcut was made configurable through the `claudeCode.enableReopenClosedSessionShortcut` setting, so look at that setting if the key combination does nothing or if you want to change whether it is active.